**What's the ZDR status of event deltas in Managed Agents? And does a transcript go away when the session finishes?**

Event deltas, the beta Claude Managed Agents feature for previewing response text while it is generated, are not eligible for Zero Data Retention (ZDR). One exception exists: self-hosted Managed Agents under Legacy ZDR.

On your second question, a transcript stays. Sessions in Managed Agents are stateful resources, and their transcripts persist until you delete them. The fact that the preview text itself is only a temporary display aid does not change the feature's eligibility. If you want a transcript removed, you have to delete it yourself.